Most Claude API skill evals end without charts or inline transcripts, and the cause is packaging: the script that draws them is left out when the skill is extracted, as is its `lib/` directory. Where it is present in the skill directory, a reviewer gets trend charts, diffs for each round, transcripts that render attachments and tool calls, and a sortable case table holding all metric scores and side-channel columns. That usually absent full viewer is `build-report.mjs` in `shared/evals/report/`.